A retail analyst has a weekly sales summary that Claude runs automatically in the cloud. Her administrator begins collecting more detail in the logs, and she asks whether she must rebuild the task for it to count.

She doesn't. In Cowork's OpenTelemetry monitoring (Team and Enterprise plans), saving the **Content capture** checkboxes, which choose what events carry beyond metadata, also applies to existing scheduled tasks in the cloud. It starts with the next run that begins its own session.

If the analyst continues an earlier run's session, new events can carry content that was selected after that run. With **Full model API traffic** selected (the request and response bodies of model calls), those events can also carry the session's earlier prompts, responses, tool inputs, and tool results. Not every organization has the checkboxes yet.